A newly hired account executive wonders what an AI assistant would be able to see in the company's CRM. She has her own permissions there and wants to know whether Claude would be held to them when looking up a prospect.

Her company uses Close CRM, and the Close MCP server in the Claude marketplace is what links it to Claude through the Model Context Protocol (MCP). The server lets Claude read Close data, and the listing gives leads, contacts, opportunities and activities as examples. Reading is "based on your Close permissions." In her case, the permissions she holds in Close are the basis for what Claude reads. She can ask about a lead, a contact at that company, an opportunity or past activities, and Claude's read access follows her Close permissions.